A chat keeps working even after its message thread (the Messages API beta that stores a conversation server-side) has been abandoned. The Python code still calls `client.beta.messages.create` with the same model and limits, but it includes the system prompt and all messages on every turn. It passes no `thread` argument and leaves out the `message-threads-2026-08-12` beta. This request is the pattern's unthreaded fallback, reached when neither a continue nor a create request produced a reply.

```python
if reply is None:  # no thread for this conversation
    reply = client.beta.messages.create(
        model="claude-opus-5-6", max_tokens=16000, cache_control={"type": "ephemeral"},
        system=SYSTEM,
        messages=history + new_messages,
    )
```